**We've enabled a team channel for our Discord bot through the Claude Code plugin. How do I control when it speaks up there and who can set it off? I left the channel's `allowFrom` empty, so I'm guessing nobody can trigger it yet.**

That guess is backwards: an empty per-channel `allowFrom` lets any member trigger the bot, still subject to `requireMention`. Each channel entry under `groups` in the Discord plugin's `access.json` carries two settings. When `requireMention` is `true`, the bot responds only to @mentions and replies. The channel's own `allowFrom` list restricts triggers to the senders it names, identified by snowflake (Discord's numeric user ID). This entry limits the bot to two members, who must still mention it or reply to it:

```json
"846209781206941736": {
  "requireMention": true,
  "allowFrom": ["184695080709324800", "221773638772129792"]
}
```